**Claude Opus 4.5 and Claude Haiku 4.5: 64K output maximum**

Claude Opus 4.5 and Claude Haiku 4.5 can produce at most 64K output tokens in a Claude API request, half of the 128K that the other thinking models allow. `max_tokens` counts thinking and text together, so both must fit inside that figure. Extended output, the beta that raises the maximum for batches on some models, is not available for either of them.